A Claude Code mod that touches files or starts processes directly, in an organization under HIPAA, faces the two rules its `Read`, `Write` or `Bash` equivalent would face: `blocked-tool` and `unread-ceiling`. Built-in and organization mods are let through if no hook rewrote the call. `next.origin.provenance` likewise clears the bundled `sec-default` mod when it runs `$.fs.stat` on a `.claude` folder or on a settings file or `keybindings.json` inside it. The `hipaa-default` mod checks `$.fs.read`, `$.fs.list`, `$.fs.stat`, `$.fs.exists`, `$.fs.write`, `$.process.run` and `$.process.spawn` this way, each named by `op`.